Each iteration of `client.beta.messages.tool_runner`, a beta helper in the Anthropic Python SDK, sends one API request. If the response includes a call to one of the tools supplied in `tools`, the runner itself calls that tool. The result is returned to the model in the next iteration.

```python
runner = client.beta.messages.tool_runner(
    max_tokens=1024,
    model="claude-opus-5-6",
    tools=[get_weather],
    messages=[{"role": "user", "content": "What is the weather in SF?"}],
)
for message in runner:
    print(message)
```

Here `client` is an `Anthropic()` instance and `get_weather` is a function decorated with `@beta_tool`.